Skills, a beta feature of the Claude API that packages instructions, code and resources, can be stacked several to a request without bloating the prompt. The Claude Cookbook tutorial of October 14, 2025 explains why: each skill costs only its metadata, the name plus the description, until it is actually used. In the Anthropic Python SDK, the skills go in the `container` argument of `client.beta.messages.create()`:

```python
container={
    "skills": [
        {"type": "anthropic", "skill_id": "xlsx", "version": "latest"},
        {"type": "anthropic", "skill_id": "pptx", "version": "latest"},
    ]
}
```